**I switched Excel to "Automatic except for Data Tables" so it would hold off recalculating while Claude for M365 edits my formulas. It still recalculates constantly. Why?**

That option doesn't pause general recalculation. Automatic except for Data Tables skips only data tables, and ordinary formulas continue to recalculate after every change, including each change that Claude for M365 makes.

For large formula changes, the setting you want is Manual: on the Formulas tab, select Calculation Options, Manual. Claude then writes the formulas without a recalculation after each one. Results remain out of date until you press F9, so press it when Claude is done, ask Claude to verify the formulas, and set Calculation Options back to Automatic afterward.